The organization owner in Claude for Government can help a user who keeps hitting usage limits by moving them to a seat tier (the assigned allowance package) with a larger allowance. On a self-managed seat tier, the organization owner can also reset the user's usage limits. A seat tier change keeps the usage already accumulated in the 5-hour and 7-day windows; what changes is the size of the allowance that this usage is measured against.